**Capping the length of a generated headline**

Noor's newsroom server asks the editor app's model for headline ideas. Her only length control is a plea in the prompt to "keep it short", and her request sets no numeric limit.

In Model Context Protocol (MCP) Sampling, which lets a server request a generation through the client, `maxTokens` sets the maximum number of tokens to generate. The parameter is required, so Noor must add it:

```json
{ "maxTokens": 100 }
```

The client must respect `maxTokens`. This sets it apart from `temperature`, `stopSequences` and `metadata`, which a client may modify or ignore. When the limit is reached, the stop reason defined for the result is `"maxTokens"`.

As of protocol version `2026-07-28`, Sampling is deprecated. Noor's existing server should migrate to integrating directly with LLM provider APIs, and new implementations should not adopt the feature.